**Q: I put `sshClientPath` in our MDM profile and assumed that was the final word. We also serve config from a bootstrap server, and the path isn't being used. Why?**

In Claude Desktop on 3P, when a bootstrap server or the Admin Console delivers configuration, the MDM profile's value for `sshClientPath` (the path to the `ssh` program Code runs) has no effect alone. Set the key in the delivered configuration too.

The key also requires consent. A value from a bootstrap server applies only after the user approves it, unless machine-scoped device management set that server's address. The `trustBootstrapDelivery` key overrides that default. A value set in an MDM profile, the local configuration file or the Enterprise Admin Console needs no approval. The key exists since version 1.46388.1.